**Create an API key at the Claude Code `/login` prompt**

**Create an API key** is the Console sign-in option at Claude Code's `/login` prompt that has Claude Code make a Console API key and store it with the developer's other credentials. It is the choice that new sign-ins must take after a Claude Console organization turns off **Allow signing in to apps without an API key**. In VS Code, developers pick the option that creates an API key. The alternative, **Sign in with your Console account**, fails in such an organization, and the developer may see `This organization doesn't allow signing in without an API key. Use an API key, or ask an admin.`